# `/mnt/c/` and Claude Code speed on WSL

`/mnt/c/` is the path through which WSL (Windows Subsystem for Linux) reads Windows files, and reading through it carries a known performance penalty. Claude Code is slow when the repository it works on sits there. Moving the repo into the WSL filesystem, under `~/` instead of `/mnt/c/...`, fixes this, and the speed difference is dramatic.